Anthropic's approach to data privacy and security is set in a specific context: artificial intelligence and large language models. When the company assesses worldwide privacy laws and regulations together with its customers' needs, it does so within that setting, which it calls unique. This framing forms part of Anthropic's answer on how it approaches GDPR or related issues.